**What's the exit condition for my `while` loop around Claude's computer use calls?**

Stop when Claude answers the user with a text response instead of asking for more tools. With `computer_toolset_20260801` on the Messages API, two steps alternate with no user input, and that repetition is called the agent loop. First, your application runs the `tool_use` blocks in order and returns a `tool_result` for each. Second, the model, for example `claude-opus-5-6`, analyzes those results to determine whether more actions are needed. A further response with `stop_reason` of `tool_use` means there is more to run, so go around again. Otherwise Claude returns text to the user and the task is over. Text alone isn't the signal when `stop_reason` is `tool_use`, since a `text` block can precede tool calls.